When debugging a run started from Go, the quickest way to reach its trace in Claude Managed Agents is to log a clickable address next to the session's status. The address has the shape `https://platform.claude.com/workspaces/default/agents/sessions/<session ID>`, where the last part comes from `session.ID` and the status from `session.Status`. Only keys in the Default workspace use the literal `default`; others need their own workspace ID there.

```go
workspace := "default" // use your workspace ID if the API key is not in the Default workspace
fmt.Printf("status=%s trace=https://platform.claude.com/workspaces/%s/agents/sessions/%s\n",
    session.Status, workspace, session.ID)
```